**I added `CLAUDE_CODE_WARN_DISK_FREE_GIB` to `env` in `~/.claude/settings.json`, which is my user file and not a repo file, so it should be allowed. Why no effect?**

Claude Code reads this variable from the launch environment only, meaning the environment of the shell or job that starts `claude`. It ignores the variable in the `env` block of every settings file, including user and managed settings. Export it before you launch.

Several variables behave this way:

* `CLAUDE_CODE_WARN_DISK_FREE_GIB` and `CLAUDE_CODE_WARN_MEMORY_FREE_GIB`, which require Claude Code v2.1.304 or later
* `CLAUDE_CODE_PROJECT_DIR_NAME`, which requires v2.1.234 or later
* `CLAUDE_CODE_RESTRICTED`
* `CLAUDE_CODE_EVEN_MORE_DANGEROUSLY_SKIP_PERMISSIONS`

If exporting doesn't help, confirm that your Claude Code version meets the minimum listed.